`.env` is the file from which the claude-quickstarts version of the Linear × Claude Managed Agents example reads its configuration. The example is a runnable app bridging Linear and Claude Managed Agents, Anthropic's hosted runtime for stateful, tool-using agents. When the code lived in the claude-cookbooks repository, it read `.env.local` instead, and that filename was one of four things that changed in the move.